`transport` is the field of a `managedMcpServers` entry that tells Claude Desktop on 3P how to connect to an MCP server: over HTTP, over legacy SSE, or through a local command (`stdio`). The in-app configuration window calls the local option **Local command (stdio)**, and for such an entry `transport` is required and must be `stdio`. A further option, policy-only, connects to nothing. It sets the tool policy of a plugin's server.

```json
"transport": "stdio"
```